The matter-workspace skill in the privacy-legal plugin, from Anthropic's claude-for-legal repository, does not run a conflicts check. It manages separate workspaces for each client or engagement, and it runs an intake interview when a new matter is created, but that intake captures only what the user declares. The skill states that conflicts are the practitioner's or firm's job.